**Leadership likes percentages. What's wrong with headlining "33% faster than baseline" in my Claude app's eval summary?**

The percentage alone hides the scale. A reader can't tell from it whether a turn takes 2 s or 20 s, and the absolute value is what people will feel in production. Give the raw figure first and let the relative change follow, for example "19.8 s/turn" and then "33% faster than baseline". The same order applies to the other side-channel metrics that an eval records beside quality, such as cost per call and output tokens. Leadership still gets its percentage, along with the number needed to judge whether the result is acceptable.